Deepak operates a gateway that proxies traffic between Model Context Protocol (MCP) clients and servers. He wants to scan responses as they pass through and raise an alert whenever a soon-to-be-retired feature is in use, and he asks which field to parse.

SEP-2596, MCP's feature lifecycle and deprecation policy created 2026-04-17, gives him no such field. It defines no wire-level deprecation signal. It mentions one possibility as an example only: a `_meta` deprecation field on responses, comparable to the Kubernetes `Warning` header. Adding that would be a Standards Track change, which falls outside SEP-2596 because it is a Process SEP. Deepak should not build his alert on SEP-2596 promising a `_meta` field. Under that policy, deprecation warnings come through official SDKs and the changelog.